Speak AI is a plugin that appears in the Claude plugin marketplace on claude.com, and the company of the same name, Speak AI, is credited as its maker. It works through MCP, the Model Context Protocol, which connects Claude to outside tools and data. According to its listing, the plugin covers five kinds of tasks: searching transcripts, summarizing meetings, extracting quotes, creating clips, and managing media stored in Speak AI.